**Q: To continue a refused Claude response on a fallback model, can I paste `response.content` back in unchanged?**

Clean it first. Fallback credit (Messages API, beta `fallback-credit-2026-07-01`) lets a second model continue a refused answer when `stop_details.fallback_has_prefill_claim` is `true`. Two edits come before appending: remove tool calls that have no result, then strip whitespace from the end. In the Python SDK:

```python
def continuation(content: list[BetaContentBlock]) -> BetaMessageParam:
    blocks = [block for block in content if block.type != "tool_use"]
    if blocks and blocks[-1].type == "text":
        blocks[-1] = blocks[-1].model_copy(update={"text": blocks[-1].text.rstrip()})
    return {"role": "assistant", "content": blocks}
```

The filter discards `tool_use` blocks. If the last remaining block is `text`, `model_copy` makes a trimmed version. Given the refused `response` and your original `messages`, build the retry with `messages = [*messages, continuation(response.content)]` and send the refusal's token in `fallback_credit_token`.